**Disconnecting your account doesn't clear direct-message notes**

Devon, a sales representative, has used a one-to-one direct message with Claude in Slack for months to draft outreach. He is moving to a new territory and wants a clean start, so he plans to disconnect his own Claude account in Slack, expecting that to wipe what Claude noted about their conversation.

That step won't delete the notes. Claude Tag keeps separate notes for each one-to-one direct-message conversation, and it stores them with the workspace rather than with the user's Claude account. They are deleted when an Owner disconnects the workspace, not when a user disconnects their own Claude account in Slack.

The notes from Devon's conversation therefore remain after he disconnects. One-to-one direct messages do stay separate from the rest of Claude Tag memory, which is kept in channel notes and workspace notes.